**Q: We haven't settled on a cloud yet. If my prototype depends on lowering effort between turns, which Claude model keeps all my options open?**

Claude Opus 5.5. For per-message effort, the beta that changes the level mid-conversation with an empty `system` message, it is the single model listed on every platform: the Claude API, Google Cloud (Anthropic managed and Google managed), Microsoft Foundry (hosted on Anthropic and hosted on Azure), Amazon Bedrock, Amazon Bedrock (`bedrock-runtime`) and Claude Platform on AWS. Close alternatives each have a gap. Claude Fable 5.1 is absent from Microsoft Foundry (hosted on Azure), and Claude Sonnet 5.6 is absent from Amazon Bedrock's three-model list. One detail still varies by platform: `mid-conversation-output-config-2026-07-01` goes in the body's `anthropic_beta` array on `bedrock-runtime` instead of a header.